Risk detection checks the sessions of agents that you pick in self-hosted Claude Managed Agents and reports what it finds, organized by risk and by agent. You turn it on in the console that runs on your own server. The checks send recent session content to your inference provider, and you are billed for those calls. Only the agents selected for review are covered, and the selection can be changed after setup.